Daniel leads a four-person engineering team at a pet-supply store that is planning an AI agent for its website. His questions are practical: how the pieces should fit together, how to keep responses quick, how to keep spending under control, and how to tell whether the agent is any good.

Anthropic has a companion guide to its commerce agents blueprint that addresses these topics. The blueprint itself, announced on Sep 2, 2026, is a working reference for building a shopping agent that acts for the customer and a merchant agent that acts for the store. The companion guide walks through the architecture, latency, and cost techniques, and it also covers how to evaluate an agent. Latency here means how long the agent takes to respond. Daniel's team can build from the blueprint and read the guide for each of his four questions.